**Which Claude models does Circleback run on?**

At the time of Anthropic's case study, Circleback integrated two models throughout its platform: Claude Haiku 3.5 and Claude Sonnet 4. Together they powered what the case study calls comprehensive meeting intelligence. Circleback's platform included meeting processing pipelines that turn conversations into clear, actionable outcomes, agentic search across a team's meeting history, and custom automations such as creating Linear tasks and updating CRMs. The pairing of Haiku 3.5 and Sonnet 4 reflects Circleback's setup as Anthropic described it in that case study.